**Q: What are the filter names for amount ranges, dates, counterparties and method on TRES Finance sub-transactions? I keep guessing and getting them wrong.**

The tres-rollup-rules skill in the TRES Finance plugin for Claude Code keeps a reference of verified names for the GraphQL `subTransaction` query and says to use them exactly. Ranges come in lower and upper pairs: `amount_Gte` and `amount_Lte` for the amount, `fiatValue_Gte` and `fiatValue_Lte` for the fiat value, and `timestamp_Gte` and `timestamp_Lte` for dates. Counterparties are filtered with `sender_Identifier_In: [String]` and `recipient_Identifier_In: [String]`, both of which take arrays of strings. For methods, `tx_MethodId: String` accepts a single value. To see a breakdown across methods, you group by `tx__method_id` instead.